**Q: I keep hearing that EvenUp "runs on Claude." What does Claude actually do there, what does EvenUp contribute itself, and how widely has it been used?**

The work is divided in two layers. Claude models do the reading, extraction and reasoning over case material. On top of that, EvenUp adds personal injury (PI) data, domain expertise and proactive automated workflows. As for scale, Anthropic's EvenUp case study reported that the firms using the platform, from solo practitioners to multi-state practices, had resolved more than 200,000 cases and secured more than $10 billion in damages for injury victims.